**Who does what: dividing Claude CMEK setup between Claude, Entra and Azure Key Vault owners**

Bringing a customer-managed encryption key (CMEK) from Azure Key Vault into Claude touches three areas, each with its own rights and tasks.

| Area | Required rights | Tasks |
| --- | --- | --- |
| Claude | Organization Admin on Claude Platform; Owner or Primary Owner on Claude Enterprise | Confirm that CMEK is turned on for the organization, the Compliance API is on, and Anthropic has approved the organization for Access Transparency |
| Entra tenant | Application Administrator, Cloud Application Administrator, or an equivalent custom role | Create Anthropic's service principal |
| Key vault | Ability to create keys and assign RBAC roles on the vault | Create the key, assign the role, and keep a diagnostic setting for `AuditEvent`, without which Anthropic's key operations leave no audit trail |

The Claude administrator has one more task that depends on the product. On Claude Platform, it is choosing a workspace that retains data, preferably a new one, since existing data stays under Anthropic's key. On Claude Enterprise, it is learning which features turn off or change.

The Entra administrator creates the service principal from Anthropic's published client ID and passes the `id` field of the output to whoever assigns the role with the Azure CLI:

```bash
az ad sp create --id 8635ae1a-3e5d-44e8-a4ed-e0f614466f87
```

An "already exists" error means the `id` can be fetched instead:

```bash
az ad sp show --id 8635ae1a-3e5d-44e8-a4ed-e0f614466f87 --query id -o tsv
```

That client ID belongs to `anthropic-cmek-client-us`. Never substitute an ID or name sent by email or chat.